**How can I see a "couldn't be loaded" comment message when the person beside me sees a normal page?**

*Same organization, same control, and we can both attest.*

That pattern fits one of the message's causes. The Security posture page in claude.ai can fail to load the comments for just you. In that case another member might load the page without the message, and a reload can end it.

The other cause is a single stored comment that the page cannot load, which gives every member the message. Checking with another member who can attest, as you did, helps tell the two apart. Reload and try again, don't clear the attestation, and contact your Anthropic account team if the message stays.